**Where Enterprise Frontier Safeguards appears in a ZDR-only rollout**

Vendors on Claude Platform whose end customers apply to Anthropic for zero data retention (ZDR) meet the name Enterprise Frontier Safeguards in four places. Each mention means something different.

*The vendor's approval is required.* Anthropic has to approve the vendor's company for Enterprise Frontier Safeguards, and an unapproved company applies for it. Approval is all that is needed, since setting the feature up is optional. The vendor may also accept the ZDR terms before the approval comes through.

*The end customer's form carries the name.* In the Verification Portal, an end customer opens **Programs** and completes the Enterprise Frontier Safeguards application. A customer seeking nothing beyond ZDR uses that same form.

*The terms are separate.* A vendor admin must accept the **Platform Zero Data Retention terms** in the Verification Portal, and the Enterprise Frontier Safeguards terms don't stand in for them. Missing terms are a question for the account team. Traffic is normally separated before acceptance. Afterward the vendor verifies that access is on and holds each customer's traffic in place until the approval check passes.

*Onboarding to the feature itself is a separate process.* When an end customer wants both, ZDR comes through the application path, and Enterprise Frontier Safeguards comes through Anthropic's process for onboarding a customer who applies to Anthropic.

Some vendors should pause before any of this. One that checks and marks end customers' eligibility itself follows a different route altogether. One that uses a cloud platform, or whose end users can't direct or prompt the model, has dedicated guidance from Anthropic to read first.